**We've got lots of teams asking for Claude Tag. Should we just switch it on everywhere at once?**

The recommended approach is gradual. Set the organization's spend ceiling once, then expand Claude Tag (Claude working in your Slack channels) one channel at a time, in three rings:

1. **Ring one:** a single pilot channel that your own admin team lives in, so you notice every quirk.
2. **Ring two:** one team doing real work in its channel, with its own instructions.
3. **Ring three:** everyone who asks.

During the first week, check the Usage page for spend by channel and the Activity page for what's scheduled, or ask Claude Tag in the channel what it has been working on. Move to ring two only once your day-one setup and those checks have become uneventful.